Recommending how to allocate an ads budget is one of the tasks covered by Automations.app's Ads Reporting & Optimization plugin in the Claude marketplace. When such recommendations are the primary task, Claude is told to work from economics that are mature and comparable, together with business conversion value. The skill that gives this direction is `ads-budget-allocation`.